**Q: I'm new to tuning Claude API speed. Aren't "shorten the prompt" and "reword the prompt" the same technique?**

They're treated as separate levers, a lever being a change that moves some part of the wait. Making the prompt shorter falls under the input-tokens lever, and the questions there are what the prompt holds, what could go, and which part of the wait a shorter prompt moves. Working on wording once the model and effort level are settled falls under the output-tokens lever.

Rewording isn't a universal fix. It can shorten the wait in some places and not in others, so work out for your own code where it can help before spending time on it. The tooling differs too: `/claude-api prompt-audit` reviews prompt text for dated, repeated or contradictory instructions, while `/claude-api hillclimb` tries wordings against your eval.